**A sandbox tool reaches a host that isn't on the allowlist**

An admin of Claude Desktop on third-party (3P), version 2.42304.0 or later, may see a tool in Chat's advanced file analysis sandbox, the VM where Claude runs code on attachments, connect to a host absent from `allowedEgressHosts`. This is expected when the tool came from a plugin and the plugin declares that host. Other commands stay limited to the listed hosts. The exception covers command-line tools that a plugin adds to the sandbox, and it extends to the plugin's declared hosts.